An IT support lead, Henrik, compares two tickets about the same event: a colleague signed out of the desktop app and the remote link to a coding session ended. One screenshot tells the user to run `/login`, while the other talks about "the app running this session."

A difference in Claude Code version can explain the mismatch. Before v2.1.238, when the Claude desktop app or IDE hosting a Remote Control session signed out or switched accounts, Claude Code sent the app the `run /login` messages that it uses for a failed Remote Control login refresh. From v2.1.238, both cases produce lines that begin `Remote Control stopped — the app running this session`, followed by either the signed-out wording or the different-account wording. Henrik can check each machine's version and remember that an app-hosted session gets its login token from the app, not from `/login`.